# Decision Guide: Claude Tab or Code Tab for a Scheduled Task

Claude Desktop on third-party (3P) can schedule a saved prompt from either tab. The tabs treat unattended runs differently. In both, a step that needs approval makes the run wait and notifies the user.

| Situation | Claude tab | Code tab |
|---|---|---|
| Unanswered approval prompt | Declined after two hours; later prompts in that run are declined at once | Denied after about 48 minutes |
| Result | Run goes on without those steps and reports **Scheduled task skipped a step** | Run stops |

Two details qualify the table. In the Claude tab, a waiting prompt delays the task's next scheduled run. In Code, a prompt for a connector tool that the user set to always need approval is denied after 45 minutes, and the run goes on without that step.

**If the task uses a built-in connector's write tools:** these make runs wait by default. A Claude tab task in the **Auto** permission mode is the exception, since the safety classifier decides most such calls without asking. From version 20.12914.0, most Microsoft 365 write tools also skip the wait in the Code tab in **Auto** or bypass permissions mode, even with `mcpScheduledTaskApprovalLifetimeDays` set. Setting the tool to `"ask"` in `toolPolicy` keeps the prompt.

**If the task may pause itself:** from version 19.28495.1, an unattended run of a recurring Code task can do so without asking in every permission mode. The user is notified, and the task's page shows **Paused** with **By Claude**. A deny or ask rule for `mcp__scheduled-tasks__update_scheduled_task` still applies. In the Claude tab, pausing without asking requires version 20.12914.0 or later, **Auto**, macOS or Linux, and the safety classifier's consent.